Suppose a clinic student asks to remove the "NOT substantive advice" notice from `/client-letter` in Anthropic's legal-clinic plugin. Claude's instructions are to point out that a safeguard would be degraded, check that the user accepts the trade-off, and recommend talking with the supervisor beforehand. The same flagging and confirmation apply when the professor asks, while the referral to a supervisor is meant for students. These instructions belong to `/legal-clinic:customize`, the skill for editing the clinic profile.